**Switched models, got a 400 about data retention**

*Same key, same code, only the model name changed. The Claude API now answers with a 400 mentioning retention. We're on legacy zero data retention, if that matters.*

It matters. Some Claude models require 30-day data retention, and when your legacy zero data retention (Legacy ZDR) arrangement doesn't cover the model you call, the Claude API returns a 400 `invalid_request_error`:

```text
In order to access this model, your organization or workspace must have data retention enabled.
```

Claude Mythos models are the exception: for them the same situation produces a 404 `not_found_error`, which can also mean you lack access to the model. To use your new model with retention, call it from a workspace with 30-day retention enabled. That setting covers the workspace's requests to every model.